**What Anthropic can and can't touch in your bucket**

A cloud administrator at a travel-itinerary startup is documenting access to an Amazon S3 bucket that Anthropic writes to. A colleague asks whether Anthropic can read back the conversations stored there, or edit the replies that the team files about safety matters.

Under Enterprise Frontier Safeguards (EFS, in beta) with customer-owned storage, Anthropic can read two things in question here: Safety Cases (records of status, policy categories and similar details) and the team's Safety Case Responses. On Amazon S3, that reading happens through the review role. On Google Cloud Storage, Anthropic can read the same two items.

On both bucket types, Anthropic's identities can't read Transcripts, the readable copies of prompts and responses. They also can't write or change Safety Case Responses. The administrator can record Safety Case Responses as read-only for Anthropic and Transcripts as unreadable to its identities.